Dana works on a help desk. An accountant reports that Claude for Excel failed on a workbook yesterday, so Dana searches the company's OpenTelemetry collector for his email address and finds nothing. The company runs Claude for M365 against Amazon Bedrock.

This is how a direct-provider deployment behaves, whether on Bedrock, Vertex AI, Foundry or an LLM gateway. Its audit trail has prompts, tool inputs and outputs, and document URLs, but no Claude user identity unless members sign in through the Enterprise Admin Console.

One way to attribute spans to a user is a per-user attribute in `otlp_resource_attributes`, the key that labels every span and log record sent to the collector. With `entra_sso=1`, a bootstrap endpoint receives the user's Microsoft Entra token and can return a value for that person:

```json
{
  "otlp_endpoint": "https://otel-collector.example.com",
  "otlp_resource_attributes": "enduser.id=alice@example.com,team.name=platform"
}
```